For an internal service target, a developer at a surf-shop product-description tool wants to write "key problems detected in 30 minutes." Her workspaces send Claude roughly a dozen requests an hour.

That traffic is below what the figure assumes. With organization webhooks on the Claude API (beta, header `webhooks-2026-10-07`), events about a customer-managed encryption key usually arrive on this schedule when every workspace using the key sees about one Messages API request a minute:

* `external_key.failed`: within 30 minutes of someone disabling the key or removing Anthropic's access.
* `external_key.recovered`: about 30 minutes after the key works again.

Lighter traffic makes both slower, so her target should allow more time. These are usual times and not guarantees. She should also note that requests might still be succeeding when `external_key.failed` comes in, which doesn't make the event mistaken.